MCPB is a format for a local MCP (Model Context Protocol) server that is packaged together with its runtime. The person installing it handles a single file, and the server then runs without Node, Python or any other toolchain being present on that person's machine. The build-mcpb skill, part of Anthropic's mcp-server-dev plugin, describes MCPB as "the sanctioned way to distribute local MCP servers."